**Why a design system appears organization-wide without anyone sharing it**

An Owner on a Claude Team or Enterprise plan might find a design system in Artifacts that is shared with everyone, or even set as the default, though nobody did that there. The likely cause is a move from standalone Claude Design. Published, non-private design systems come over shared with the whole organization. The old default carries over as the default too, except where the organization had chosen an Artifacts default beforehand.